**Q: When do customers see a new name on my live Linked billing app: at save, or at approval?**

At save. A change to a live Linked billing app takes effect as soon as the Claude Console saves it, which means customers see the new name while Anthropic is still reviewing it. The review doesn't hold the edit back, so proofread before you confirm.

During the review, the app's status reads **In review**. When it ends, Anthropic usually emails the result to the person who saved the change. With invoiced billing, where Anthropic invoices your organization for its API usage, no change starts a review. Linked billing belongs to the Claude Platform OAuth beta.